**Q: My desktop notifications from Claude Code now include the first words of Claude's answer. I liked the plain ones better. Is there a switch?**

There is. Claude Code 2.1.353 (December 18, 2026) changed desktop notifications to show two details: the session's name and the start of Claude's reply. The change applied to most claude.ai accounts, so not every account shows these previews.

To hide them, open the configuration in Claude Code:

```
/config
```

Then turn off "Show previews in local notifications". With that option off, the session's name and the beginning of the reply are hidden from the notification.